**We'd like Claude Tag sessions to call one of our services with authentication. What happens once I put a credential on a Bundle?**

Sessions that use the Bundle can then reach the credential's hosts and paths with any HTTP method, and Claude Tag adds the credential to those requests. You add it with Create Bundle Credential in the beta Claude Tag API:

```
POST /v1/organizations/claude_tag/bundles/{bundle_id}/credentials
```

There is a limit in an Anthropic-hosted environment. There, this behavior does not apply to Claude's fetch tool, and it does not apply to API requests and Git operations on GitHub.